One tool comes with the Dice integration for Claude. Under the Tools heading of its Claude Marketplace page there is a single item and nothing else. The integration exists to let people find active tech jobs on Dice by talking with Claude, and the name of that one tool is `search_jobs`.